**VoiceOver cutting off Claude's reply in VS Code**

VoiceOver users of Claude Code in VS Code used to have Claude's last reply cut short by the phrase "Ready for your input." That interruption ended with the release of December 3, 2026, which also removed the duplicate announcement of an agent's state in the new look. Both changes were part of the improved screen reader support that Claude Code 2.1.336 brought to the VS Code extension.